**I'm testing a Claude model that isn't in the eval viewer's price list. Do I have to patch the viewer?**

No patch is needed. For evals in the `/claude-api build-eval` layout, add a `prices` map to `.claude/hillclimb/<flow>/_state.json` for any model missing from the full viewer's built-in price table. Its shape is:

```
prices: {model_id: {in, out}}
```

The viewer uses those input and output rates when it derives `cost_usd` from each row's `model` and `usage`. In the eval cost recipe, cache writes are priced at 1.25× the input price. Cache reads have no single figure, since their price differs by model. The runner stays free of price math either way.